The performance-report skill in Anthropic's Marketing plugin sets out a seven-step optimization process:

1. **Identify** the metrics underperforming against target or benchmark.
2. **Diagnose** where in the funnel the problem is (impressions, clicks, conversions, retention).
3. **Hypothesize** the cause (audience, message, creative, offer, timing, technical).
4. **Prioritize** the fixes with the biggest impact for the least effort.
5. **Test** the hypothesis with an experiment designed to validate it.
6. **Measure** whether the change improved the metric.
7. **Scale or iterate** by rolling out wins broadly and iterating on inconclusive or failed tests.